**Our team has piled up a lot of Anthropic API keys across three different projects, and honestly nobody remembers which key belongs to what. Is there any way to sort things in the Console?**

Workspaces in the Anthropic API Console address this. Anthropic introduced them on September 10, 2024 as unique environments, and one of their functions is grouping related resources. Three kinds of resources can be organized this way: API keys, usage data and settings. They go into logical groups that align with your projects or your environments. With three projects, you could align a Workspace with each one; a team that thinks in terms of development, staging and production could group by environment instead.